An IT administrator gets a ticket: Word keeps dying on a user who relies on Claude for M365. He needs to learn whether it crashed or hung, and why.

He starts with the time of the problem and the user's transcript, downloaded from the Claude pane. Next come the Windows records. Reliability Monitor, opened by pressing Windows+R and running the command below, shows a daily timeline of crashes and hangs:

```text
perfmon /rel
```

Event Viewer logs event 1000 for a crash and 1002 for a hang, and Windows Error Reporting files cover both. Third is the Office Telemetry Log, with add-in CPU and error events; it stays off until an admin enables it. Last is his OpenTelemetry collector, with a trace for every user turn. The Windows and Office records exist on Windows only.